**Q: We run a small organization and always seem to hear about federal grants too late to put together anything good. Where should we be looking?**

The grant-rfp-writer skill in Anthropic's Small Business plugin names two places in its `opportunity_sources.md` reference. The first is Grants.gov, for federal discretionary grants, which you can filter by eligibility category, CFDA or Assistance Listing number, and agency. The second addresses your timing problem: agency grant pages and forecasts. Many agencies, the reference says, publish a forecast months before the notice itself. It rates that lead time as worth more than anything else on its list, "because it is the only way to prepare rather than react."